To find out which permissions a particular RBAC Role grants, a developer working with the Claude API sends a GET request to a path that ends in `/permissions` and contains the role's identifier. That identifier fills the `rbac_role_id` path parameter, so each request concerns one role. The full route is:

```
GET /v1/organizations/rbac_roles/{rbac_role_id}/permissions
```

Anthropic's API reference calls this endpoint List RBAC Role Permissions.